**Writing a lookup table that translates model IDs between AWS offerings. What goes in the Claude Haiku 4.5 row?**

Three values, one for each way of reaching Claude Haiku 4.5 through AWS:

- Claude Platform on AWS: `claude-haiku-4-5`
- Amazon Bedrock, `bedrock-mantle` (the Messages API integration): `anthropic.claude-haiku-4-5`
- Amazon Bedrock, `bedrock-runtime` (InvokeModel and Converse): `anthropic.claude-haiku-4-5-20251001-v1:0`, preceded by a `us.` or `global.` inference profile prefix

The Claude Platform on AWS form is the shortest and carries no `anthropic.` prefix. From `bedrock-mantle`, dropping that prefix produces the right ID. From `bedrock-runtime`, the inference profile prefix, the `anthropic.` prefix and the `-20251001-v1:0` ending all come off, so give your table two possible inputs for that integration, one for `us.` and one for `global.`.